**I'm tired of re-explaining my project every morning. If I install Remember, will Claude Code really know what I did yesterday without me writing notes?**

Yes, that is what the Remember plugin is described as doing. It captures your Claude Code sessions automatically, compresses them through Claude Haiku into tiered daily logs, and reloads context when you start a new session. According to its marketplace listing, Claude then remembers what you worked on yesterday: the files you changed, the decisions you made and where you left off. None of this needs manual effort from you, because the capture and the reload both happen on their own.